**No-project spend from a team that only works in projects**

*Our analysts keep every claude.ai chat inside a project and use Research heavily. What could be filling the row that has no project ID?*

Research is one source of such rows. A Usage and Cost Analytics API report grouped by project and project tag puts part of each claude.ai Research run's cost in rows with no project ID, and such rows have no tag value either. The chat's own messages are treated differently: they still count under the chat's project. A Research run started from a project chat therefore leaves cost in two places, and this is expected behavior. The grouping is in beta and uses the header `analytics-usage-cost-2026-08-24`.